**Bash executes on my machine, so why not answer a long build command with `status: "running"`?**

Where the tool runs isn't the test. On the Claude API, bash is an Anthropic-schema client tool, like the text editor, memory, and computer use tools, and calls to those tools can't be async. Give the agent a custom tool for its slow commands and declare the wait tool beside it:

```json
[
  {
    "name": "run_build",
    "description": "Build one package. A build takes minutes.",
    "input_schema": {
      "type": "object",
      "properties": { "package": { "type": "string" } },
      "required": ["package"]
    }
  },
  { "type": "wait_20261101", "name": "wait" }
]
```

On a model that supports async tools, you can answer a `run_build` call right away with a running result and send the build's outcome when it's ready.